When the same approvers or the same verdict would be repeated across several rules of a Claude Approvals policy, the value can be written once and given a name. Five kinds of value qualify: a piece of text, a number, a boolean (`true` or `false`), a list, or a single map. Rules then pull the value in by one of two routes: a `"@name"` reference placed where the value goes, or the `use` key, which copies an entire map into the rule, as in `use: ["@strict"]`. The names are declared under `locals`, at the top of `.claude/approvals.yml`.